**Connectors blocked after deploying a URL allowlist**

Suppose you restrict MCP servers by URL in a Claude Code self-hosted environment (a Team and Enterprise public beta) and still want claude.ai connectors to work. The allowlist also governs connectors that Anthropic delivers, so they are blocked unless it covers the routes Anthropic proxies them through. Extend `allowedMcpServers` with entries matching `https://api.anthropic.com/v1/code/mcp/*`, `https://api.anthropic.com/v1/code/sessions/*`, and `https://api.anthropic.com/v2/ccr-sessions/*`. These patterns are the Anthropic proxy paths for delivered connectors.